# Union Types in the Claude API Beta Messages Reference

Many types in the beta Messages API are unions: a value takes the form of one member from a fixed list. Three unions with two members and one with six show how the pattern works.

The resumption types come in pairs. `BetaResumptionParam` is either `BetaResumptionEnabled` or `BetaResumptionDisabled`. A second pair, `BetaStopDetailsResumption`, reports whether a stop has a token: `BetaResumptionAvailable` says that it does, and `BetaResumptionUnavailable`, whose `type` is `"unavailable"`, says that it does not. The vocabulary separates the two unions, with "enabled" and "disabled" belonging to the parameter type and "available" and "unavailable" belonging to the stop details.

One member can appear in several unions. `BetaRefusalStopDetailsResumption`, which applies to refusal stops, reuses `BetaResumptionUnavailable` and pairs it with `BetaResumptionAvailableOnOtherModel`. Code written for the general union therefore meets a different "available" member when it handles a refusal.

`BetaRawContentBlockDelta`, the type for content block deltas, is wider. Its six members are:

1. `BetaTextDelta`
2. `BetaInputJSONDelta`
3. `BetaCitationsDelta`
4. `BetaThinkingDelta`
5. `BetaSignatureDelta`
6. `BetaCompactionContentBlockDelta`

The summary line of this type names the first three members and then says "or 3 more", which stands for the thinking, signature and compaction deltas. A program needs all six cases to cover the union completely.